**I want to defer loading for just the browser tools I rarely need and keep the rest loaded. Will `configs` let me mix?**

No. On the Claude API, the `configs` object of the browser use tool's `browser_toolset_20260801` entry holds per-member settings, and all enabled members must share one `defer_loading` value. Differing values cause an `invalid_request_error`. Three other mistakes fail the same way: a key that isn't a member name, a field other than `enabled` or `defer_loading` in a member's value, and a `configs` that leaves no member enabled.

If the goal is fewer input tokens, disabling members you don't use reduces the toolset's token count:

```json
{
  "type": "browser_toolset_20260801",
  "configs": { "zoom": { "enabled": false } }
}
```